`param.IsOmitted(any)` is a helper function in the Anthropic Go SDK for the Claude API. It confirms the presence of any request field tagged `omitzero`, the tag that keeps an unset field out of the serialized request. It also works on request unions, which are structs holding one `Of`-prefixed field per variant: pass a variant field to learn whether it is set. With an illustrative union that has `OfCat` and `OfDog` fields:

```go
animal := AnimalUnionParam{OfCat: &Cat{Name: "Whiskers"}}
if !param.IsOmitted(animal.OfCat) {
	// the OfCat variant is set
}
```